**Nothing to report in a brand-new conversation**

A conversation that holds only one user message contains no thinking from Claude yet. A request like that to Claude Sonnet 5.5 gives the prefix check, which verifies that content before a returned thinking block hasn't changed, no block to examine. A developer who adds the beta header `thinking-binding-controls-2026-08-01` and tries it on a single prompt should expect exactly this: with no thinking sent back on the first turn, the Claude API response comes with an empty `input_transformations` array.